**Task Manager for GoHighLevel: an overview**

Task Manager for GoHighLevel is a plugin in the Claude marketplace, found under claude.com/marketplace/plugins. Its purpose is to let a person manage GoHighLevel tasks from the chat. The listing names the everyday jobs that it handles: drawing up a plan for today, showing overdue and open tasks by person, creating new tasks from plain words, giving tasks new dates and marking them done. Project boards are covered as well, on one condition: Project Management has to be turned on in the user's GoHighLevel location.

The plugin has two kinds of parts. The first is a connector named Makebox Ghl, which connects to mcp.makebox.ai. The second is a set of seven skills, each described by what it does and when to use it:

- add-tasks
- complete-tasks
- find-tasks
- more-gohighlevel-tools
- move-tasks
- plan-my-day
- project-boards

Five of these deal with ordinary tasks: adding, completing, finding, moving and planning them. The project-boards skill deals with GoHighLevel Project Management, and more-gohighlevel-tools deals with the parts of GoHighLevel that are not tasks.

The tools that the plugin gives access to are MakeBox tools. According to the listing, a single MakeBox plan covers all of those tools and all MakeBox plugins for GoHighLevel, in its words: "One MakeBox plan covers all the tools and all MakeBox plugins for GoHighLevel."